**Running Claude Code self-spawns through a corporate launcher**

Where a corporate launcher is in use, the processes that Claude Code starts of itself need to pass through it as well. Claude Code 2.1.208 made agent view and the background service respect such a launcher: each self-spawn of Claude Code runs through a required wrapper executable. The name introduced in that release for this behavior is `CLAUDE_CODE_PROCESS_WRAPPER`.